**Built-in schema checks in `betaZodTool` and `@beta_tool`**

TypeScript's `betaZodTool`, which is built on Zod schemas, and Python's `@beta_tool`, applied to a function with typed parameters, both validate tool input on the developer's behalf in the Claude SDK's beta tool runner. This matters with `eager_input_streaming`, where the Claude API streams parameters unvalidated. If the parsed input fails the schema, `run` is never called. The Python protection depends on the parameters having types, as below, and TypeScript's separate `betaTool()` helper offers no such check.

```python
@beta_tool(eager_input_streaming=True)
def search_database(query: str, limit: int) -> str:
    ...
```